**I figured `agents.update` in Managed Agents would have some approval step. If it doesn't, where does our review process fit?**

`agents.update` has no built-in approval workflow, and any key in the workspace can call it. Put the review on the pinned version number instead. Have production callers pass an explicit agent version, kept in config, when they create sessions.

That splits the work in two. Creating versions is exploratory: anyone can add one, and it sits on the server with no traffic. Changing the production pin is the real change, and that config update goes through your normal review. Reviewers approve a version number rather than a code diff. This only works if production is pinned, since callers using the bare agent ID get the latest version automatically.